With a demo due this afternoon, the founder of a plant-identification app wants a page listing recent events in her Claude organization. She uses the Claude API through a Claude Console organization that has no parent organization, and she worries about a waiting period.

The Compliance API's Activity Feed supplies those events, and an eligible standalone organization like hers can enable it directly. An organization admin opens the Compliance page at `platform.claude.com/data-controls/compliance` and turns on the **Compliance API** toggle. The change takes effect immediately, and it starts activity recording.

The second step is the credential. A standalone organization on the Claude API creates a new Admin API key (`sk-ant-admin01-...`) on the Admin keys page in the Claude Console, and that key reaches the Activity Feed. Compliance Access Keys aren't an option, since they are limited to organizations in a Claude Enterprise tenant.